Having just submitted her exported notes from another AI service, Amara, a museum educator, wants a quick check that Claude now knows about her exhibitions and her preferred tone. Her first idea is to quiz Claude with a dozen test questions.

Claude's memory import flow includes a simpler check. Once the import is complete, the updated memory appears shortly after. Amara can then click the "See what Claude learned about you" button, which starts a new conversation using this prompt:

```
I updated my memory. What did you learn about me?
```

She can compare Claude's answer with the text she pasted, and she can also review the individual entries in the memory panel. Gaps are possible. Memory imports are experimental, so Claude may not always incorporate imported memories, and because Claude's memory focuses on work-related topics, personal details unrelated to work may not be retained.